A procurement manager at a company with sites in several countries is filling in a comparison sheet. One column asks which Claude models would be on offer if Claude ran in the company's own data center.

The relevant offering is Claude via AWS AI Factories, which places Claude models on premises on infrastructure that AWS deploys and operates. When Anthropic announced it at AWS re:Invent, it said customers will have access to Claude Opus, Claude Sonnet and Claude Haiku models. A fourth name carries a condition: access to Claude Fable will vary by geography. On his sheet, the manager can list Opus, Sonnet and Haiku as announced and mark Claude Fable as dependent on location, since an answer for one site may not hold for another.